**I'm new to the Meeting Prep Agent plugin, and I assumed client-review just lays out the portfolio numbers. Is that all it gives me before a review meeting?**

No, it goes beyond the numbers. The client-review component of Meeting Prep Agent, a plugin in the Claude marketplace, prepares for client review meetings with four elements: a portfolio performance summary, an allocation analysis, talking points and action items. The first two cover the figures, while the talking points and action items address the meeting itself. To do this, client-review pulls account data together into what the listing calls "a concise meeting-ready format".